**Worked Example: Matching a Game's Task List to Unity's Claude Code Plugin**

Suppose a developer is building a small 2D game in Unity and uses Claude Code with Unity's official plugin, a package of curated skills. The developer writes down the work ahead and compares it with the subjects that the plugin's skills are listed as covering.

| Task on the developer's list | Matching subject in the plugin's coverage |
|---|---|
| Lay out levels on a tile grid | 2D and tilemaps |
| Build the main menu and settings screen | UI (uGUI and UI Toolkit) |
| Sell an extra level pack inside the game | In-app purchases |
| Release the game in a second language | Localization |
| Let two people play together | Multiplayer |
| Create a shader for a water effect | Shader Graph |

Each of the six tasks lines up with one of the six subjects named for the plugin. For the menu, the choice between uGUI and UI Toolkit does not take the task outside the stated coverage, because the plugin's listing names both.

The remaining question is how the skills come into use. In this example the developer opens the game's project in Claude Code and starts on the first task. Because it is a Unity project being worked on in Claude Code, the plugin's skills load automatically, which is the behavior that the plugin's Claude marketplace listing describes.